**`#compact_before_next_turn` at the start and end of a run**

`#compact_before_next_turn` (Anthropic Ruby SDK beta tool runner, `compact-2026-09-04` beta) schedules the replacement of the runner's messages with a summary. Called on the last turn, it makes the runner compact and then stop. Called before the first request, it makes the compaction the first request, unless a turn is paused. With manual stepping, `#next_message` only returns the last message once the run has finished; to compact after that message, schedule the compaction and step once more.

```ruby
runner.compact_before_next_turn
message = runner.next_message
```